**How do I get Claude Duet? Phone only?**

Claude Duet (research preview) is a standalone app for iOS and Android, and you can also use it from a computer by opening it on the web at claude.ai. If you don't have access yet, join the waitlist. Whether you can use it depends on your plan and your country.

When your turn comes, you get an invitation email. Open that email on your phone and follow the setup steps for iPhone or Android. Then sign in with the Claude account you already use, since Claude Duet runs on that account and draws on the memory, skills and connectors you have set up there.